Ideas for her thesis analysis code tend to reach Lena on the bus, far from the office computer that holds the project. She wants to kick off fresh Claude Code work there from her phone.

Remote Control lets a phone or browser start a session that runs on her computer, on Pro, Max, Ultra, Team and Enterprise plans (API keys are not supported). First she makes the folder available, in one of two ways.

In a terminal, she runs this in the folder and leaves it running:

```bash
claude remote-control
```

In the Claude Desktop app, she sets the Remote Control dropdown to **Continue and start new sessions** or **Only start new sessions** and leaves the app open. If the dropdown isn't shown, she uses the terminal. A folder missing from the **Folders** list in Desktop's settings should be added only if she trusts it, because Desktop marks added folders as trusted.